**Q: I spend most of my week on billing review in TeamConnect. I assumed the Mitratech Legal plugin for Claude only deals with matters, not invoices. Am I right?**

No, invoices are covered too. The Claude marketplace listing for Mitratech Legal says the plugin lets Claude review TeamConnect invoices along with their line items, so the review can reach individual entries rather than stopping at the invoice as a whole. The listing also says Claude can look up timekeeper rates and hours. For billing work, that means you can ask Claude to go through an invoice's line items and pull up the rates and hours for timekeepers.